Code copied from another internal project asks Google for a token addressed to the company's own backend URL. A developer at a scuba-trip agency reuses it in a Python itinerary writer on Cloud Run and wonders what address the Claude API expects.

That address is the audience, the consumer a token is issued for. Anthropic's Workload Identity Federation setup for Google Cloud uses `https://api.anthropic.com` in three places. It is `match.audience` in the federation rule that Anthropic checks tokens against. It is the `audience` requested from the metadata server, or the argument given to `fetch_id_token` in Python:

```python
AUDIENCE = "https://api.anthropic.com"
request = google.auth.transport.requests.Request()
google.oauth2.id_token.fetch_id_token(request, AUDIENCE)
```

It is also the `aud` claim to confirm after decoding the token. With the audience pinned to the exact requested value, the rule rejects tokens issued for other consumers, including one addressed to the agency's backend.